A startup's finance lead keeps monthly and annual forecasts and has just entered an opening share sale. The balance sheet balances, yet she suspects other links could still be broken.

The 3-statement-model skill in the model-builder plugin of Anthropic's financial-services repository lists core linkages that must always hold. Beyond the balance, cash and net income checks, four more differences must equal zero:

- Closing Cash (Monthly) − Closing Cash (Annual)
- Prior retained earnings + net income + stock-based compensation (SBC) − Dividends − balance sheet ending retained earnings
- Change in Common Stock/APIC (additional paid-in capital) on the balance sheet − Equity Issuance in financing cash flow
- Equity Raised (Year 0) − Beginning Equity Capital (Year 1)

The first ties her two time scales together, and the last two test the share sale. Formula details are in the skill's `references/formulas.md`.